Every Monday, an online shop owner spends half an hour assembling the same search traffic report, and wonders whether it could be ready before she sits down. Scheduling in Claude Cowork, the task-delegation workspace in the Claude desktop app, addresses this. Austin Lau of Anthropic reported in June 2026 that scheduling runs his own Google Search Console reporting automatically every week. The work used to take him about 30 minutes a week; by his account it now takes five. Those five minutes go to the part that needs his judgement: filling in missing context and workshopping the callouts. His figures describe his own workflow, but the shop owner can follow the same pattern, setting up the report once, scheduling it weekly, and keeping the final review for herself.